**I'm using `claude-opus-5-5` with a self-hosted sandbox in Claude Managed Agents. Can I drop the beta header on a recent model like that?**

Keep it. Self-hosted sandboxes, which move an agent's tool execution onto infrastructure you control while Anthropic keeps running the agent, are in beta on every model, and `claude-opus-5-5` is no exception. Requests that use the feature need this beta header:

```text
managed-agents-2026-04-01
```

Beta headers give you access to experimental features and new model capabilities before they become part of the standard API. Switching models won't remove the requirement. The model is a setting on the agent, not on the environment, and whichever supported model you configure there, the same header value is required.